**How can I check whether the exemption Anthropic gave us applies to the Cyber Verification Program? I inherited this setup and nobody here remembers.**

Ask your Anthropic account team. A data retention exemption is Anthropic's authorization to use Claude Fable or Claude Mythos models under Legacy ZDR, and holding one doesn't guarantee that it covers the Cyber Verification Program. The account team can confirm coverage and give you more information.

Should the answer be no, the same team is who you discuss options with. An organization that has no account team can contact the Anthropic sales team at https://claude.com/contact-sales. Coverage matters because a Legacy ZDR workspace without an exemption covering the program gets no program access.